When a `failed` result reaches Claude depends on the state of the conversation. The result is how an application ends an async tool call early on the Claude Messages API, after having answered it with `status: "running"`. For a conversation that the application has stopped working on, adding the result to `messages` is sufficient. No request is needed, and the result takes effect the next time the conversation is sent. For a conversation that continues, the result belongs in the next request.